**Review notes on a draft proposal to buy the Claude Team plan**

A team lead circulated a purchase proposal for the Claude Team plan. Five of its statements need correcting before it goes to finance.

> "Our usage goes into one shared pool, so a heavy user could lock everyone out."

Team limits are per member. If one person reaches the limit included with their seat, teammates' limits stay as they were and they keep using Claude.

> "We'll buy one Premium seat and rotate it among the three analysts."

Each seat is for a single named individual, and usage limits can't be shared or transferred between members. Three analysts need three seats.

> "Premium is unlimited, and Standard equals Pro."

Neither half holds. A Standard seat includes 1.25x the Pro plan's per-session usage allowance, and a Premium seat includes 6.25x. Standard and Premium seats each have a weekly usage limit too, and it applies across all models.

> "We can definitely cap every person's spending separately."

Soften this. The plan's spend controls let an organization set a spending cap for itself as a whole. Caps on individual users exist where available, so the proposal should confirm that option before promising it.

> "The plan includes nothing for the Claude API."

Monthly credits for the Claude API are part of the Team plan, as they are for the Claude Max and Ultra plans. The proposal should list them among the inclusions.